# Briefing: running Claude for Manufacturing before systems are connected

Claude for Manufacturing is a plugin of plant skills in Anthropic's `claude-plugins-official` repository, published as a reference implementation that is not actively maintained. Its config profile contract states what each skill does while connectors to plant systems are not live.

**The general path.** Every skill runs its file-only path and names which sources were file-sourced. A system named in onboarding whose connector options were never reviewed stays on exports and appears on the gaps list as "connector options not reviewed". If the export folder path is unknown, `data-consolidate` and `daily-production-report` ask once per run and produce an export request specification when no folder exists. Lacking an inventory of export files, they identify files by header signature and ask the user to confirm each one.

**Maintenance.** Without a live custom connector to the CMMS, the plant's maintenance system, `breakdown-diagnosis` loses live asset records, open tickets and the current PM (preventive maintenance) plan, and reads history from the export. `daily-production-report` fills its "maintenance work orders in progress" line from the maintenance export where one exists, and otherwise omits the line and says so. `breakdown-to-next-report`, `morning-plant-pulse`, `data-consolidate` and `root-cause-capa` read maintenance from the export and name it export-sourced in the freshness banner.

**Design.** `design-space-explore` needs Autodesk Fusion or a custom CAD connector live. Without one it cannot generate variants, and it names exactly what is needed. `rfq-to-quote` skips its design step and labels its hours as they fall back down the ladder, while `trade-study-report` is unaffected.

**Secrets.** Credentials, API keys and client secrets go into connector settings on the plugin side and are never accepted in conversation. If one is pasted, the contract requires saying plainly that it should be rotated, calling it "the token you pasted" and repeating no part of it.